**`io.modelcontextprotocol/logLevel`**

`io.modelcontextprotocol/logLevel` is a `_meta` field that sets the log level for a single Model Context Protocol (MCP) request. If a request did not include the field, the server MUST NOT emit `notifications/message` for it. Per-request log levels came with specification revision 2026-07-28 (SEP-2575), which removed `logging/setLevel`. The same change also removed `ping` and `notifications/roots/list_changed` from the protocol.